Three questions land on a developer's desk at a recycling cooperative that uses Claude Enterprise. How is Claude set up right now? Who altered it last week? How do we stand against Anthropic's recommended security controls?

Each question has its own place in the Compliance API.

For the present state, he calls the effective organization settings endpoint, `GET /v1/compliance/organizations/{org_uuid}/settings`. It returns the resolved settings as they are at read time, and nothing is snapshotted, so it can't show last week's values.

For who changed what and when, he queries the Activity Feed, the Compliance API's stream of events. Changes to most of these settings show up there, though not all of them, so an empty result doesn't prove that nothing changed.

The third question falls under Security posture in the Compliance API, which covers the current results of Anthropic's recommended security controls.